Setting `enable_web_search` is the condition under which two shopping flows in anthropics/commerce-agents get the `web_search` tool. Both flows look up the catalog with `search_products` and `get_product_details`, and both can show results through `present_products` and `present_comparison`. One of them goes further: it reads buying guides through `search_policies` and adds `present_guide` to its presentation tools. That flow is `purchase-research`, and the one without those two additions is `search-discovery`.